To be explicit, a developer on an HVAC dispatch assistant copied the list of permissions from the customer-approval step into the request that renews each contractor's Claude credentials. Renewals now fail with `invalid_scope`.

The assistant uses Linked billing in Claude Platform OAuth (a Beta Service). On a refresh at `auth.claude.com`, `invalid_scope` means that the request sent a `scope` parameter or that `billing:attribution` is no longer on the app. Here the fix is to remove `scope`.

Related errors have their own fixes:

- `invalid_client`: the client assertion, the JWT from the app's identity provider that authenticates the app, failed. Check its claims.
- Another `4xx`, such as `invalid_request`: correct the request.

None of these errors revokes anything, so contractors don't need to link again, and the same refresh token can be resent once the cause is fixed. `invalid_grant` is different: it means to stop sending the token.